**Q: Tool list change notification in MCP: where's the subscription ID?**

It sits in the notification's metadata. Under the 2026-07-28 version of the Model Context Protocol (MCP) specification, the message a server sends when its tools change is `notifications/tools/list_changed`, and it identifies the subscription in `params._meta`, using the key `io.modelcontextprotocol/subscriptionId`. The subscription in question is the `subscriptions/listen` stream that the client opened with `toolsListChanged: true`.

Here is a complete notification for a subscription identified as `listen-1`:

```json
{
  "jsonrpc": "2.0",
  "method": "notifications/tools/list_changed",
  "params": {
    "_meta": {
      "io.modelcontextprotocol/subscriptionId": "listen-1"
    }
  }
}
```